`BetaManagedAgentsCredential` is the object that the Claude API's beta Update a Credential endpoint returns. It represents a credential stored in a vault, and sensitive fields are never returned in responses. A 200 response for a static bearer credential shows the type and server URL under `auth` but no token:

```json
{
  "id": "vcrd_011CZkZEMt8gZan2iYPQfSkw",
  "archived_at": null,
  "auth": {
    "mcp_server_url": "https://example-server.modelcontextprotocol.io/sse",
    "type": "static_bearer"
  },
  "created_at": "2026-03-15T10:00:00Z",
  "metadata": {
    "environment": "production"
  },
  "type": "vault_credential",
  "updated_at": "2026-03-15T10:00:00Z",
  "vault_id": "vlt_011CZkZDLs7fYzm1hXNPeRjv",
  "display_name": "Example credential"
}
```